Three people in one company want simpler output from Claude Code for different reasons. Tomasz reads his terminal on a braille display. Aiko works over a slow connection to a remote machine. Dev wants a clean transcript of a session to paste into training notes for new hires.

One feature suits all of them: the screen reader mode of the Claude Code CLI, which prints plain, sequential text with labels and without visual embellishments. It was built with screen reader users and for them, yet it also helps anyone who needs plain output for a braille display, a slow connection, or a transcript. On Claude Code version 2.1.181 or later, each of them can start a session in this mode with `claude --ax-screen-reader`.